**"from the MCP SDK for" in Claude Code sign-in errors**

The text `from the MCP SDK for`, shown with a redacted server URL, marks a sign-in error that Claude Code redacted before showing or logging it. Claude Code does this for an MCP server whose URL has a query string or a long random-looking path segment, since it treats such a URL as possibly secret. Different MCP SDK errors share this shape. The hidden error can be `Refusing to send credentials to non-https token endpoint` only when the token endpoint uses `http://` at an address other than `localhost`, `*.localhost`, `127.0.0.1`, or `::1`.